The hiring-screener skill in Anthropic's small-business plugin counts screening without a rubric, meaning a set of criteria for scoring candidates, as a failure mode. Its reasoning is that scoring then runs on impressions, that impressions are where bias lives, and that nothing exists to show an owner or candidate who asks why. If the job post came with no scoring rubric, the skill tells Claude to point this out before reading any resumes and to offer to build one. The skill's example estimates ten minutes for that work.